Microsoft Foundry has stable support for Claude's web search tool. Its platform listing names only the basic version, `web_search_20250305`, without dynamic filtering, the feature in which Claude filters search results with code before they enter the context window. Foundry deployments hosted on Anthropic do have dynamic filtering available. The same feature is also offered on the Claude API, Claude Platform on AWS and Claude Models on Google Cloud (Anthropic managed).